A film production company tracks Claude spend by show code. A researcher tagged her chat with the code, later moved it into a shared "Archive footage" project, and kept working. The developer notices that the later usage has no show code in the report.

The report groups by `tags.claude_apps[<key>]`, the chat and session tag dimension in the Usage and Cost Analytics API (beta, header `analytics-usage-cost-2026-08-24`). Usage inside a project that had no value for the tag is reported with a `null` value. The value that the chat or session carried before the move doesn't change this. The thing to check is whether "Archive footage" had a show code when the usage occurred.

A related case gives the same result: usage that took place in a project but has no project recorded also has a `null` `tags.claude_apps` value. Both kinds of rows are expected.